Update Plugin Marketplace, an endpoint of the Claude API's Plugins API for Claude Enterprise organizations, can be called with curl. This request makes `available` the default installation setting of the marketplace whose ID is in `$MARKETPLACE_ID`, using an Admin API key with the `write:plugins` scope:

```bash
curl https://api.anthropic.com/v1/organizations/plugin_marketplaces/$MARKETPLACE_ID \
    -H 'Content-Type: application/json' \
    -H 'anthropic-version: 2026-10-21' \
    -H "Authorization: Bearer $ANTHROPIC_API_KEY" \
    -d '{
          "default_installation_preference": "available"
        }'
```

No `anthropic-beta` header is sent, so `anthropic-version` is required.